`tool_result` blocks pair one-to-one with the member `tool_use` blocks in a turn of Claude's browser use tool, and several of them can share a single `user` message in the Messages API. Each carries the `tool_use_id` of the call it answers. Answer every call, or the API rejects the next request.

```json
{
  "role": "user",
  "content": [
    {
      "type": "tool_result",
      "tool_use_id": "toolu_01NRLabsLyVHZPKxbKvkfSMn",
      "toolset_name": "browser",
      "content": [{ "type": "text", "text": "Navigated to https://example.com/docs" }]
    },
    {
      "type": "tool_result",
      "tool_use_id": "toolu_01UvHU5cDyTZ2vXKf5wCkPqR",
      "toolset_name": "browser",
      "content": [{ "type": "text", "text": "button \"Search\" [ref_4]" }]
    }
  ]
}
```